**`mcp_toolset`: all tools on by default, or a chosen few**

An `mcp_toolset` with no further configuration enables every tool that its Model Context Protocol server exposes to a Claude Managed Agents (beta) agent. Narrowing the set takes two edits: set `default_config.enabled` to `false`, then explicitly enable each wanted tool in `configs`. In this entry, only `get_issue` and `list_issues` are on:

```json
{
  "type": "mcp_toolset",
  "mcp_server_name": "github",
  "default_config": { "enabled": false },
  "configs": [
    { "name": "get_issue", "enabled": true },
    { "name": "list_issues", "enabled": true }
  ]
}
```